# Design note: an unattended operations agent built on MCP

**Goal.** A background agent should respond to high-priority incidents for one service overnight, when nobody is at a keyboard. As part of its response it starts a long diagnostic operation on a Model Context Protocol (MCP) server and needs the result. These are two different kinds of waiting, and each gets its own mechanism.

**Waiting for an incident: MCP Events.** The agent doesn't cause incidents; they happen in an upstream system. MCP Events, the official extension identified as `io.modelcontextprotocol/events` and currently in Beta, lets a client subscribe with arguments to upstream events so that an agent can react with no user present. This design matches all three situations that the extension is suited to:

- It reacts to upstream activity. Incidents belong in the same class as new messages, repository pushes, payments and calendar changes.
- It runs unattended and needs something to wake it.
- It wants a filtered stream. Subscription arguments narrow the feed to "P1 incidents for service X" instead of every incident.

**Who decides what happens next.** Delivery and reaction are separate responsibilities. The client SDK passes each event to the agent runtime, and the runtime chooses the response. In this design, the runtime starts a new agent turn for every incident that it receives.

**Waiting for the diagnostic: MCP Tasks.** Here the client started the long-running operation itself and is waiting for its result. That case belongs to MCP Tasks, so the design does not model "diagnostic finished" as an event.

| Need | Origin | Mechanism |
| - | - | - |
| Learn of a new incident | Upstream system | MCP Events |
| Get the diagnostic result | The client's own request | MCP Tasks |